A maintenance planner at a bottling plant replaced a bearing this morning. The repair does not appear in the afternoon's defect investigation, and he wonders whether the plant's lack of a live link to its work-order software makes the analysis useless.

The `root-cause-capa` skill in Anthropic's Claude for Manufacturing plugin treats that gap as minor. If Limble is not included, or no connector to a maintenance management system (CMMS) is live, maintenance history still arrives in the scheduled export through the `data-consolidate` skill. The maintenance-correlation check runs on it unchanged.

What changes is freshness. A repair logged after the last export, like his bearing, will not be on the timeline at all. For that reason the skill tells Claude to name maintenance explicitly as an export-sourced input in the evidence appendix, so that it does not read as live.